**Q: Fastest way to pull up Claude without leaving the window I'm in?**

Use quick entry in the Claude desktop app. It is a small Claude window that opens on top of whatever app you're using, so you can type a question without switching windows.

- On a Mac, double-tap Option.
- On Windows or Linux (beta), press the shortcut you set in Settings.

If you prefer the mouse, click the Claude icon in the menu bar on a Mac or in the system tray on Windows. That icon can be shown or hidden with the Menu bar setting (Mac) or the System tray setting (Windows) in the desktop app's Settings.